Two keys exist side by side for a while when an integration changes its Claude Compliance API credential without interruption. The replacement is made first with matching scopes, the integration is pointed at it, and a successful run is confirmed. The previous key is deleted only after that check, because deletion applies to the next request. One difference can appear in the replacement: a Console Admin API key created while the Safety Cases API is available picks up the Safety Cases scopes as well. This sequence is how a key is rotated.